Blocking is the outcome in Claude Tag, the second generation of the Claude app in Slack, for any outbound request that nothing allows. Three things can allow a request: a rule (the match conditions Agent Proxy checks to decide where a credential can be attached), a domain entry, or the network access setting of the environment, which is the sandboxed compute configuration the session runs in. With none of the three permitting it, the request is blocked.